The workspace count allowed for a Claude Platform organization is up to 1,000 by default. Archived workspaces are left out of the count, and so is the default workspace. An organization that needs more contacts its account team. The default workspace is a special case in other ways too: every organization has one, and it cannot be renamed, archived or deleted.